Changing how Word's own titles and headings look in a generated file means redefining the built-in styles under their exact IDs: "Title", "Heading1", "Heading2", "Heading3". A paragraph reaches them through its `heading` option, where `HeadingLevel.HEADING_1` maps to "Heading1", `HeadingLevel.HEADING_2` to "Heading2" and `HeadingLevel.TITLE` to "Title".

```javascript
new Paragraph({ heading: HeadingLevel.HEADING_1, children: [new TextRun("Heading 1")] })
```

The redefined styles are placed in the `paragraphStyles` array of the `docx` JavaScript library, a technique taught in docx-js.md in Anthropic's Resume Generator demo.